Leon shuffled all the passages from his product manuals into random order before asking Claude to describe each one, thinking it would spread the load evenly. His logs show fewer tokens read from cache than he hoped for.

The ordering works against prompt caching. In Contextual Embeddings, as shown in the Claude Cookbook contextual retrieval guide (published September 13, 2024), each request contains the full document plus one chunk, and Claude returns a short context that situates the chunk. The full document is written to the cache once and then read repeatedly, for each chunk of that document. Processing documents sequentially rather than shuffling chunks is crucial for cache efficiency. The guide's Python code submits work document by document:

```python
for doc in dataset:
    for chunk in doc["chunks"]:
        futures.append(executor.submit(process_chunk, doc, chunk))
```

Leon should also expect manuals with many chunks to benefit more than short ones.